**Claude as a language model provider in Apple's Foundation Models framework**

Apple's Foundation Models framework gives Swift apps a session object, `LanguageModelSession`, for talking to a language model. Claude for Foundation Models is a Swift package, hosted at github.com/anthropics/ClaudeForFoundationModels, that plugs Claude into this framework as a server-side language model. It exists so that apps on Apple platforms can use Claude through the framework's own interface.

The integration rests on a protocol. The package makes Claude conform to the framework's `LanguageModel` protocol, which means that a session backed by Claude is driven with the same calls as a session backed by Apple's on-device model. The `respond(to:)` method, streaming, guided generation, and tool calling behave the same way with either one.

Although the programming interface is Apple's, the network traffic is not. The app sends each request straight to the Claude API. Apple has no place in that request path, and it sees neither the prompts nor the responses.

Billing follows the same line. Anthropic charges the usage to the developer's Anthropic account at standard API pricing. For that reason, the developer's organization must have either credit available or an active billing method.

The package is a beta offering on the Claude API. It is built against the server-side language model API that Foundation Models gained in the OS 27 betas, and its APIs might change while the beta lasts.